`GET /v1/organizations/webhooks`, the list request for Claude API organization webhooks (beta), fails for all endpoints while Anthropic can't use the default workspace's customer-managed encryption key, provided any endpoint depends on that key. An endpoint depends on the key once the key has encrypted one of its values. Create, update, and replace-secret requests usually fail for all endpoints too. The narrower failures are get requests, delete requests, and deliveries of every event type, which fail for the endpoints that depend on the key.